`user.tool_confirmation` and `user.custom_tool_result` are the events that your client posts to answer a subagent's pending request in a Claude Managed Agents (beta) multiagent session. The first answers a permission request and identifies the call with `tool_use_id`. The second returns the result of a custom tool and identifies the call with `custom_tool_use_id`. Each subagent works in its own session thread, and the server delivers either response to the correct thread automatically.